**Parsing times in a Message Batches API response**

A value like `"2024-08-20T18:37:24.100435Z"` in a Claude API Message Batch response is a string in RFC 3339 datetime format, so it calls for a date-time parser rather than numeric handling. Five moments in a batch's life are reported this way: when it was created, when it expires (24 hours after creation), when processing ended, when cancellation began and when it was archived. The matching fields of the Message Batch object are `created_at`, `expires_at`, `ended_at`, `cancel_initiated_at` and `archived_at`. The last three are typed as string or null, which parsing code needs to allow for.